Compaction on demand is a beta feature that Claude Fable 5.2 supports with the `compact-2026-09-04` beta header. It lets you decide when older turns of a conversation are replaced with a summary. Along with mid-conversation tool changes, also in beta, it helps keep the history append-only. The prefix check on Claude Fable 5.2 requires such a history: it tests whether anything before a thinking block has changed since the model produced that block, and a failing request gets a 400 error.